**Q: My Legal Builder Hub scan came back clean. That means the skill passed a security audit, doesn't it?**

It doesn't. In Anthropic's Legal Builder Hub plugin (claude-for-legal repository), both the installer and the `skills-qa` skill scan community skills for prompt-injection patterns: override or authority claims, out-of-scope reads and writes, external URLs, hidden unicode, shell execution and credential asks. These checks are AI-heuristic scans and are explicitly labeled as such. The README puts the limit plainly: "a clean scan is not a security audit, it is a prompt to read the text yourself." After a clean result, you should still read the skill's text before deciding to install it.